The phrase `is below minimum supported version` shows up in the log when an MCP tunnel client in Claude Enterprise is too old. The usual fix is to upgrade to the latest release. One case takes a different route: a research preview tunnel on a release before 3.0.0 follows the procedure for upgrading from research preview. A research preview tunnel's page in claude.ai shows a **Beta** badge or **Beta token**, or has no **Connect tokens** section.